A new server deployment, a changed plan or different granted scopes are legitimate reasons for an MCP server's tools, resources or prompts to differ from one moment to the next. The connection in use is not a permitted reason, and neither is an earlier request sent on it. SEP-2567, created 2026-03-11, sets this MUST NOT for the Model Context Protocol's `tools/list`, `resources/list` and `prompts/list`, replacing older language that allowed change "over the lifetime of the connection."